**Q: How do I switch on async tools in Claude Managed Agents? What's the scope of the setting?**

The scope is one session, and you choose it at creation time. Set the `async_tools` field to `{"type": "enabled"}` when you create the session:

```json
"async_tools": {"type": "enabled"}
```

Async tools let the agent go on working and replying to messages while its tool calls run, instead of blocking on each result. The feature is in beta on select models, so the request needs the beta header `managed-agents-2026-04-01`. Before you enable it, check that your client answers each tool call that needs a confirmation or result as soon as that call's event arrives.